`404` is the status the Claude API returns from `POST /v1/user_profiles/{id}/action_urls` in two different cases. One is that creating Verification Portal enrollment links isn't enabled for your organization. The other is that the endpoint can't find the user profile ID in the path. Since the status code is identical for both, verify the ID first.